**Our local MCP server is Windows-only, so its command sits only under the Windows override in Claude Desktop on 3P. I figured the entry simply doesn't exist on Macs. Correct?**

Only partly. A `stdio` entry in `managedMcpServers` whose `command` comes solely from `platformOverrides` runs just on the operating systems that have a `command`. With one under `platformOverrides.win32` alone, the server does not run on macOS or Linux, and its `toolPolicy` does not apply there.

The entry still counts as a managed server on those systems, so Claude Code drops MCP servers that users add. No other entry can use its name either. Older versions and some later ones drop a local entry with no `command` of its own, so until all devices are updated, put the Windows values in the entry itself.